Dana, an associate provost, has been assembling her own list of AI links for the university: a blog post here, a video there, all pasted into a shared document that nobody finishes reading. She wants one organized place to send people so the whole campus gets more capable with AI.

Claude Academy has a collection built for this, called Claude for higher education. Its stated purpose is to build AI fluency across a campus, and it gathers three kinds of material: courses, guides, and workflows. Dana can replace her patchwork document with a link to https://academy.claude.com/collections/higher-education. People who open it will find a group of courses marked "Start here", which gives newcomers an obvious first step.